"Did it work?" asks the developer of a ski resort's snow-report generator, staring at a JSON response. He has just sent the generator's Okta token to Anthropic for the first time and has two different fields called `access_token` in his terminal.

The two belong to different stages of Workload Identity Federation on Claude Platform. Okta's `access_token` is the signed JWT that identifies the workload. Anthropic's comes back from the exchange and is the short-lived token for the Claude API.

A successful exchange with Anthropic has two marks. Its `access_token` starts with `sk-ant-oat01-`, and it carries an `expires_in` value measured in seconds. If both are present, the setup is verified. An exchange that fails with a `401` `authentication_error` (message `Authentication failed`) has its deny reason listed on the authentication history page in the Claude Console.